To learn when a Claude Managed Agents deployment's latest scheduled run really began, the Anthropic Terraform provider's `anthropic_beta_deployments` data source offers a dedicated timestamp. A manual run leaves it unchanged, and archiving the deployment keeps it intact. Until one scheduled run has completed, it stays null. The attribute belongs to the cron variant of the schedule and is named `items.schedule.cron.last_run_at`.